Three items remain on the checklist of a developer moving a podcast-production assistant into Git: the token for the audio host, a style-guide PDF uploaded last month, and the individual editing runs. She wants a file for each, as she has for her Claude Managed Agents agent.

`ant apply`, the Anthropic CLI command (`ant` 2.18.0 or later) that syncs resource files from a repository, manages none of the three. Credentials, uploaded files and sessions are outside its scope.

The token belongs in a vault, and `ant apply` handles a vault as a container only. The vault's file creates and renames it:

```yaml
# vaults/team.yaml
display_name: Podcast team
```

She adds the token separately, with `ant beta:vaults:credentials create` or through an SDK. `ant apply` never reads or diffs it. The PDF goes through `files upload`, and her application starts each run with the SDK's `sessions.create()`.